**The `tool_used: Skill` grader**

A `tool_used: Skill` grader is what a Claude Code plugin author puts in an eval case to measure how often a plugin skill triggers. It gives a measurement across realistic prompts, in place of trying prompts by hand one at a time. Run the eval case with this command, and repeat the run after each change to the skill's description:

```shell
claude plugin eval
```